Someone using Claude as an individual who wants to search Synapse for biomedical datasets needs a Synapse.org account, because setup ends with authenticating to that account by following the provided instructions. Before that step, the person goes to Claude's connectors directory, opens the listing and connects it to Claude. The listing to look for is Synapse.org.